What can Claude see when it searches biomedical literature, and what happens to the queries? The material is limited to publicly available research articles, with no patient data or personal health information accessible along the way. Queries serve only to retrieve the articles relevant to them. These privacy and data usage terms describe the PubMed connector in Claude.